**Long agent session, prompt caching on. What happens to my cache hits each time Claude discovers another tool?**

The cache is preserved. The Claude API's server-side tool search tool, which lets Claude find tools in a large library without every definition being loaded, appends the schemas it discovers to the request. Nothing is swapped in for what was already there, so the cached prefix remains intact.

Compare that with rewriting the `tools` array yourself between turns. That array is at the very front of the prompt prefix, which means editing it invalidates the entire cache. An agent that needs a few tools at a time from a large collection avoids that invalidation by relying on tool search.